Proxies and gateways placed in front of the Claude API may refuse the tool field that makes tool input stream unbuffered. A developer who inherits code and finds the SDK client pointed at an unfamiliar address cannot assume the field will be accepted there. The sign to look for is a custom `base_url`. Until the upstream behind it is confirmed to be the real API, tools should be sent without this entry:

```json
"eager_input_streaming": true
```